Keyword Research for Etsy is a plugin listed in the Claude marketplace for researching keywords, tags and niches on Etsy. Its listing describes four things it does for a seller. It finds phrases for the seller's product, it places estimated searches and competing listings together on one map for comparison, it shows what the top listings use, and it saves the good phrases to the seller's own keyword list. The listing offers the plugin through an "Add to Claude" link.